**The `:text` block and `JSON.parse` in the Claude Ruby SDK**

`:text` is the symbol that identifies a text block in `response.content`, where `response` comes from `client.messages.create`. After a structured outputs request that sent a raw JSON schema, that block's `text` holds JSON matching the schema. `JSON.parse(text)` converts it to a hash whose keys are strings. With a contact schema that defines `name`, `email`, `plan_interest` and `demo_requested`, the result looks like the comment below.

```ruby
text = response.content.find { it.type == :text }.text
contact = JSON.parse(text)
p contact
# {"name" => "John Smith", "email" => "john@example.com", "plan_interest" => "Enterprise", "demo_requested" => true}
```